**Q: I like having my programs print a little "starting up..." banner to the console. Fine for an MCP stdio server?**

A: Only if it goes to `stderr`. In the stdio transport of the Model Context Protocol (MCP), specification version 2026-07-28, the server MUST NOT write anything to its `stdout` that is not a valid MCP message, and a plain-text banner or debug print is not one. The server MAY use `stderr` for logging of any kind, so that is where such text belongs. A matching rule binds the other end: the client, which launches the server as a subprocess, MUST NOT write anything to the server's `stdin` that is not a valid MCP message.